Adding a top-level `cache_control` field to older Claude code that already marks the final message block can either do nothing or break the call. It does nothing if both settings ask for the same cache lifetime, for example 1 hour each. It breaks with a 400 error if they disagree, as when the block uses `{"type": "ephemeral"}` (5 minutes) and the top-level field adds `"ttl": "1h"`. This TTL comparison is an edge case of automatic caching in the Messages API.